After buying a competitor, a concert-ticketing company inherits a codebase that no single prompt can hold, and one engineer must get it searched for bugs. When work exceeds one context window, split it into parts and give each part either its own session or its own subagent.

Anthropic compared those two options on an internal defect-search benchmark. One Claude Opus 5.5 session per part, at its default effort, set the baseline. Claude Opus 5.5 acting as orchestrator over Claude Sonnet 5.5 subagents scored about the same and cost about a third less.

The engineer can build the second arrangement with multiagent orchestration in Claude Managed Agents, configuring the orchestrator agent and its subagents, each with its own model. The inherited code may split more or less cleanly than the benchmark did, so compare both on a sample.